Only one of the four Model Context Protocol (MCP) server types in Claude Code plugins is stateless: HTTP, which works by request and response. The remaining three keep state. Two of them carry traffic in both directions, namely WebSocket and stdio (standard input/output, whose transport is a process). The third, SSE (Server-Sent Events), flows server→client over an HTTP/SSE transport. These ratings come from the comparison matrix in plugin-dev's server types reference.